Approval prompts for most sandboxed shell commands reached third-party deployments of Claude Desktop in v5.11492.5 (2026-11-13). Managed macOS and Linux devices run Claude Code's sandbox by default, so they were the ones to see the new prompts. An administrator who wants the earlier behavior back sets `"autoAllowBashIfSandboxed": true` under `sandbox` in Claude Code's `managed-settings.json`, using the copy on the host when sessions run over SSH. Anyone creating that file from scratch must add the top-level entry `"parentSettingsBehavior": "merge"` as well.